**Design note: where AWS concepts appear in a Managed Agents session on Amazon Bedrock**

A tool that archives Claude Managed Agents sessions on Amazon Bedrock and records the result meets AWS concepts in four places. This note follows the beta Archive Session endpoint and its example response.

*Host.* Requests go to a regional AWS address, `https://bedrock.$AWS_REGION.amazonaws.com`. The complete address for archiving is `https://bedrock.$AWS_REGION.amazonaws.com/anthropic/v1/sessions/$SESSION_ID/archive`, so the tool needs a region as well as a session ID.

*Identity.* The example session states identities in AWS IAM (Identity and Access Management) terms. The `created_by` object is of type `role_actor` and contains an `arn` and a `role_id`. A separate object, `execution_identity`, is of type `aws_role` and contains a `role_arn`. The key names differ, so the parser reads `arn` from one object and `role_arn` from the other.

*Environment.* The value of `environment_id` in the example is an ARN (Amazon Resource Name) for a Bedrock AgentCore runtime: `arn:aws:bedrock-agentcore:us-east-1:111122223333:runtime/example-sandbox-a1b2c3d4e5`. The example's `working_directory` is `/mnt/workspace`.

*Storage.* The `resources` array in the example has one entry, of type `s3_mount`. Its S3 side is given by `s3_uri` and `region`. Its mount is described by `mount_path`, set to `/mnt/outputs`, and `mount_as`, set to `read_write`. The entry has its own `id`, `sesrsc_011CZkZB2nPq8yVxKdE4wQ1b`, and also includes `is_output`, `description`, `instructions`, `created_at` and `updated_at`. The mount path and the working directory are different paths in this example, so the tool stores them separately.